Priya runs IT for a freight company. Her team has deployed an endpoint built on the sample in the GitHub repository anthropics/claude-tag-wif-gateway-sample, and she wants to know where she tells Claude Tag about it.

She does it in Claude Tag admin settings, under Federated cloud access. The feature is in public beta, and gateways are connected by an organization Owner or an admin with full Claude Tag management permission. The steps are:

1. Open `claude.ai/admin-settings/claude-tag`.
2. Open **Federated cloud access** and, in the **Gateways** section, click **Connect a gateway**.
3. Enter the endpoint's address in **Gateway address**.
4. Select **This gateway checks that each token's subject belongs to your organization**, but only if the gateway rejects every subject outside her organization.
5. Click **Run check and connect**.

The check sends two probe requests to the gateway, and both must get the expected answer.